`cold-start-interview` is the setup skill of the Employment Legal plugin in the Claude marketplace. According to the plugin's listing, it learns the user's jurisdictional footprint and escalation rules from their handbook and termination memos. During setup it asks which states and countries have employees, and it reads seed documents that the user already has.